Who can see the output of a bulk job sent to Claude? Console users can, if they are permitted to view that Workspace's batches, and so can API requests from the Workspace where the job was created. Requests from other Workspaces cannot. Console downloads of the results can also be disabled per workspace or across the whole organization. The Message Batches API calls the underlying rule Workspace isolation.